On a small laptop, the left-hand menu of a tracker eats space that a contractor would rather give to cards. His frontend colleague looks up what the Canopy specification says. Canopy is a JIRA-like app described in `prompts/canopy/BUILD_PLAN.md`, in Anthropic's archived repository anthropics/riv2025-long-horizon-coding-agent-demo.

The sidebar is 240px wide and collapses to 60px, showing icons only. Cmd+[ or the hamburger icon toggles it, with a 200ms animation. The icons come from Lucide React at 20x20px. For the current project, the links fall under four headers. Planning holds Roadmap, Backlog and Active Sprints. Board holds the Kanban view. Reports holds Burndown Chart, Velocity Chart and Sprint Report. Project holds Project Settings, Components and Labels.